# Launch and rollback plan: adopting the 5.6 models

This plan covers an agent on the Claude API that moves from Claude Opus 5.5 to Claude Opus 5.6, or from Claude Sonnet 5.5 to Claude Sonnet 5.6, and may need to move back.

## Before launch

- **Confirm retention terms.** Opus 5.6 requires 30-day data retention unless Anthropic has authorized the organization to use it with zero data retention. This step applies only to Opus. It is the one Opus 5.6 change that Sonnet 5.6 does not share.
- **Handle schema stops.** Calls that use structured outputs or strict tools can stop with `schema_enforcement_failed` on either 5.6 model. Ship the handler first.
- **Remove `computer_20251124`.** Neither 5.6 model supports this earlier computer use tool, even on Amazon Bedrock. Code that already runs Opus 5.5, or Sonnet 5.5 on the Claude API or Google Cloud, needed `computer_toolset_20260801` there.
- **Find code that edits earlier turns.** The history-editing check, which concerns conversations whose earlier turns were changed, is enforced for every account on both 5.6 models.

## Rolling back

Opus 5.5 and Sonnet 5.5 are still served, so new conversations can return to them. Conversations already in progress need more care. Thinking blocks (the reasoning blocks replayed from earlier responses) produced by a 5.6 model do not carry to earlier models. On Opus 5.5 and Sonnet 5.5, blocks are tied to the model and the conversation.

## Replaying traffic for tests

Thinking blocks from Opus 5.6 and Sonnet 5.6 work only in the producing account or one linked to it. A test environment under an unlinked account cannot reuse captured blocks.